Museum visitors joining Lucía's remote gallery tours see buttons for operating a camera in the exhibit hall. She wants those buttons to stay in step with what the camera can do, even if that changes during a tour. Her web app runs on the Zoom Video SDK for Web, which fires `far-end-camera-capability-change` when camera capabilities change.

```typescript
client.on('far-end-camera-capability-change', (payload: {
  userId: number;
  ptz: PTZCameraCapability;
}) => {});
```

The payload has two fields, neither of them optional: `userId`, a number, and `ptz`, a value of type `PTZCameraCapability`. Lucía refreshes her buttons inside this handler using `ptz`. The events reference in the Zoom plugin for Claude lists it as one of three far end camera control events, together with `far-end-camera-request-control` and `far-end-camera-response-control`.